**Q: Claude drafted a memo section for me in Word, and one of the points is bland. Do I have to start over with a better prompt?**

No. In Claude for Word, Anthropic's add-in for Microsoft Word, you can refine a draft with follow-up feedback that points to specific source data. An example from finance memo drafting is "Too generic on point two. Use the customer count from the deck." That prompt says which part to fix, what is wrong with it, and which figure should go in.

If you work in tracked changes mode, the revised wording shows up as a revision in Word's review pane. Review it before accepting, and keep human oversight on the memo if it is client-facing.